The amendment-history skill in the commercial-legal plugin of Anthropic's claude-for-legal repository maps everyday terms to contract provisions:

- "indemnity" / "indemnification": indemnification section
- "liability" / "liability cap": limitation of liability
- "termination": term and termination
- "data" / "privacy" / "DPA": data protection provisions
- "IP" / "intellectual property": IP ownership and licenses
- "price" / "fees" / "payment": payment terms
- "auto-renewal" / "renewal": renewal mechanics

If a term maps to more than one provision, Claude is told to list the candidates and ask which one is meant.